A Claude Pro, Max, or Ultra subscriber who hits a plan usage limit in the middle of a task does not have to stop and wait. The account can switch to consumption-based pricing, where further use is billed at standard API rates and the work goes on without interruption. The feature that does this is called usage credits. Because these charges are separate from the subscription fee, the subscriber should expect them as extra items on the bill.